A marketplace listing agent fills in titles and prices, then stalls at "Add photos" because the images still need attaching to the form.

In the browser use tool on Claude Platform (`browser_toolset_20260801`), the `file_upload` member sets the files on a file-input element. It is disabled by default, so the developer turns it on in the toolset's `configs`:

```json
{
  "type": "browser_toolset_20260801",
  "configs": {
    "file_upload": { "enabled": true }
  }
}
```

Each call identifies the input through `target`, a `RefTarget` (an element reference). Files come from `paths` on the filesystem of the executor, the code that runs the browser, or from `document_ids` that the application has staged. A call can supply both, and it must supply at least one. The executor should check this itself, since the API doesn't enforce member inputs.

Anthropic's security guidance is to leave `file_upload` off unless the task needs it.